**A friend on the Claude Duet preview said it asked for approval too much. Did Anthropic do anything about that?**

Your friend's experience matches what Anthropic reported. The company said that during the research preview, Claude Duet, its proactive agent for work, occasionally raised things that didn't need the user's attention or asked too often for approval of routine tasks. Anthropic reported that the December 2026 release asked about a third less often before starting email, calendar, and document-related work. When Claude Duet does need a decision from you, it includes a recommendation so you can decide quickly.